**The `--channels` flag as the per-session opt-in**

`--channels` is the Claude Code flag that selects which channel servers are enabled for a session. A channel, a research preview feature, is an MCP server that pushes events such as chat messages into the running session. Whatever your plan or authentication method, no channel runs until you opt it in with this flag, for example:

```bash
claude --channels plugin:imessage@claude-plugins-official
```

An entry in `.mcp.json` does not substitute for the flag: being listed there isn't enough for a server to push channel messages.